A systems programmer weighing an agent-run port to Rust wants to know whether a real project got to production and what it gave up. Anthropic's July 16, 2026 article on code migrations reports on Bun, which co-founder Jarred Sumner, a Member of Technical Staff at Anthropic, migrated from Zig to Rust with Claude Code. As of that date the migration was in production. Anthropic notes that every migration has tradeoffs and gives one for Bun: about 4% of the Rust code sat inside "unsafe" blocks, mostly single-line pointer operations at C/C++ boundaries. The port produced a million lines of code in less than two weeks, and 100% of Bun's existing test suite passed in CI before merge.